**Giving Claude Code its task from a file or inline**

Instructions for Claude Code in a GitHub Actions step can live in a separate file, passed by path in `prompt_file`, or be written inline in `prompt`. For an API key, the step sets `anthropic_api_key: ${{ secrets.ANTHROPIC_API_KEY }}`. The file-based form looks like this:

```yaml
- name: Run Claude Code with prompt file
  uses: anthropics/claude-code-base-action@beta
  with:
    prompt_file: "/path/to/prompt.txt"
    claude_args: '--allowedTools "Bash(git:*),Read,Glob,Grep"'
    anthropic_api_key: ${{ secrets.ANTHROPIC_API_KEY }}
```

These inputs belong to the Claude Code Base Action, which the `uses:` line references with the `@beta` tag.